`claude mcp add` is the command that registers an MCP (Model Context Protocol) server with Claude Code. It is run from the command line and takes two things in order: a name for the server, followed by the command that starts the server.

```bash
claude mcp add [server-name] [command-to-start-server]
```

Both bracketed placeholders are replaced with real values for the server being added.